Dropping `transcripts_storage` from a refused Admin API attach request, so that only `safeguards_storage` is attached, doesn't always succeed. With customer-owned storage for Enterprise Frontier Safeguards (beta, Claude Platform), Anthropic can turn down the shortened request too. The way forward is then a bucket able to receive Transcripts and Safety Cases, or help from the Anthropic account team. The error that signals this situation is `transcripts_storage_required`.